# Worked example: `--plugin-dir` loads nothing and shows no error

A developer keeps a Claude Code plugin inside a marketplace, which is a catalog that Claude Code installs plugins from. The plugin lives at `my-marketplace/plugins/my-plugin`. To try it, she runs:

```shell
claude --plugin-dir ./my-marketplace
```

The session starts with no error, yet the plugin's skills, agents and hooks are absent.

**Cause.** The path names the marketplace root. Given that directory, Claude Code doesn't read `marketplace.json`, so nothing under `plugins/` loads and no message appears. Before v2.1.281, Claude Code loaded a marketplace root as one empty plugin named after that directory.

**Fix.** The `--plugin-dir` flag expects the plugin's own root directory, the one holding `.claude-plugin/plugin.json` and component directories such as `skills/`:

```shell
claude --plugin-dir ./my-marketplace/plugins/my-plugin
```

She then types `/plugin` and opens **Installed**, where the plugin's details pane lists its components.

**A second problem surfaces.** The **Errors** tab now shows `agents path not found: <absolute path>`. This is the same message as `commands path not found`, which Claude Code also produces for `skills`, `agents` and `hooks`. It means that a path from `plugin.json` or the marketplace entry was resolved against the plugin root and nothing was found there. The message contains the absolute path that Claude Code checked, so she compares it with the disk and sees that she never created the directory. She creates it and runs `/reload-plugins`. Correcting the path in the manifest would have been the other valid fix.